Searching the `inference:` block for an access-key field, a developer at a pet-insurance comparison site comes up empty. Her self-hosted Claude Managed Agents server is set to `provider: bedrock`, and she assumed the AWS secret would go right beside the region.

The server finds the credential on its own. It signs calls to Amazon Bedrock with whatever the AWS SDK's default credential chain discovers on the host. In a cloud deployment that can be a task role or a pod identity. On her workstation it can be `AWS_PROFILE` or `AWS_ACCESS_KEY_ID`.

A working credential is only half of it: the models that her agents use must also be enabled in the AWS account. She enables them, makes her AWS profile available to the server, and leaves the settings block as it is.